Reusing an uploaded PDF across many Claude requests avoids encoding overhead, since each request names the file by its Files API `file_id`. One platform ties that approach to the kind of deployment in use, requiring a Hosted on Anthropic deployment for `file_id` sources. That platform is Microsoft Foundry, where PDF support is otherwise available for all models through the Messages API.